**I clicked together an agent in the Amazon Bedrock console. Safe to assume its toolsets have the same default permissions as one made with the SDK?**

No. The Amazon Bedrock console sets its own values for Claude Managed Agents (beta), so read back any agent you create there and check what it holds.

The field to inspect on each toolset is `default_config.permission_policy`, which shows the permission policy, the rule for whether calls need approval, that the toolset got. It appears in the response when you create or update an agent. Java and PHP name it `defaultConfig.permissionPolicy`, while C# and Go use `DefaultConfig.PermissionPolicy`.